Large Quantitative Models, shortened to LQMs, are SandboxAQ's models for scientific work. SandboxAQ's listing in the Claude marketplace describes how they are built and what they are for. By its account, LQMs bring together two methods, physics-based simulation and machine learning. The stated aim of that combination is to accelerate two fields: drug discovery and materials innovation. This description is the listing's own claim about the models.